**Watching uncommitted changes while Claude edits**

Someone working in Claude Code's fullscreen mode who wants to follow uncommitted changes as Claude makes them can open a side panel for that purpose. Version 2.1.260, released on September 3, 2026, introduced this diff panel and placed it next to the conversation. The slash command that turned it on and off was `/diff`.